`container_upload` is a content block in the Claude beta Messages API (POST `/v1/messages`) that represents a file to be uploaded to the container. Files uploaded through it become available in the container's input directory. The block needs `type: "container_upload"` and a `file_id` string that identifies the file, and it may also carry `cache_control`. Its schema object is `BetaContainerUploadBlockParam`.

```json
{
  "type": "container_upload",
  "file_id": "FILE_ID"
}
```